An IT administrator is asked by several departments whether the software they already use can be opened inside their AI chat. She needs a list to check against.

Anthropic's announcement of January 26, 2026 introduced interactive connectors in Claude, which are tools that open inside the conversation through MCP Apps, an extension to the Model Context Protocol. It named nine tools usable directly in Claude: Amplitude, Asana, Box, Canva, Clay, Figma, Hex, monday.com and Slack (from Salesforce). She can tell the analytics group about Amplitude and Hex, the project managers about Asana and monday.com, and the designers about Canva and Figma. Box covers files, Clay covers company and contact research, and Slack covers messages. Salesforce itself was not among the nine; the same announcement listed it as coming soon.